**What a constrained product application needs in the Cyber Verification Program**

A constrained product application in Anthropic's Cyber Verification Program (CVP) covers a product that customers use for defensive security work without directing the model or seeing its raw output. The applicant should have these ready:

- What the product does, who uses it, and how customers interact with it
- Links to the product, plus supporting materials, which are optional
- A security contact
- The name and title of the company officer who signs off

Applications are accepted for Defense Access, with data retention required.